**History unchanged after a compaction attempt (Anthropic TypeScript SDK)**

A logged warning plus an untouched message history is what a runner from `anthropic.beta.messages.toolRunner()` produces when its compaction request brings back no summary. With nothing to put in place of the existing messages, the runner keeps them. This is how a compaction scheduled through `compactBeforeNextTurn()`, under the `compact-2026-09-04` beta, handles a missing summary from the API.